Request bodies sent to Amazon Bedrock's `bedrock-mantle` endpoint have the same shape as those for the Claude API, and the `model` field in them names the provider before the model. A request for Claude Fable 5 uses `anthropic.claude-fable-5`, one for Claude Opus 4.8 uses `anthropic.claude-opus-4-8`, and one for Claude Opus 5.5 uses `anthropic.claude-opus-5-5`. The opening segment common to these IDs in Claude in Amazon Bedrock is the provider prefix, `anthropic.`, dot included.